The `"format"` key of `output_config` replaces a dict-valued `output_format` in the `anthropic` Python SDK 1.x. The `{"type": "json_schema", ...}` dict describing Claude's structured output is nested one level deeper and otherwise stays the same. If the call already passes `output_config`, for example to set `effort`, the key is merged into that dict. Here `Invoice` is a Pydantic model.

```python
# 0.x
client.beta.messages.create(..., output_format={"type": "json_schema", "schema": Invoice.model_json_schema()})

# 1.x
client.beta.messages.create(..., output_config={"format": {"type": "json_schema", "schema": Invoice.model_json_schema()}})
```